**`sandbox_egress_restricted` error code**

`sandbox_egress_restricted` is an error code that the Claude API's Update Plugin Marketplace endpoint can return, with HTTP status 403. It appears as the value of `error.details.error_code` in the response body. The endpoint, which sets a plugin marketplace's default installation setting, can also return the general HTTP errors that apply to any method. It belongs to the Plugins API, available only to Claude Enterprise organizations and not to Claude Platform (Claude Console) organizations or ones with HIPAA readiness enabled.